`"type": "adaptive"` inside the `thinking` parameter leaves the decision to think with Claude. A Messages API request to `claude-opus-5-6` that uses it can therefore stream back with or without a thinking block, the content block that holds reasoning. Order is predictable when the block does appear: it streams ahead of the `text` block. In an example stream, thinking occupies index 0 and the answer occupies index 1.